What happens to inspected requests once the Inference hooks circuit breaker trips in a Claude Enterprise organization? None of them goes to your AI security server, so none receives an allow or deny verdict, and one setting decides the outcome for all of them. If that setting is **Block the request**, your users stay blocked up to the moment the breaker resets. The setting in question is your **Failure handling** choice.